**`desktop_ssh_policy_check_failed` with `backend_kind` set to `wsl`**

`desktop_ssh_policy_check_failed` is the event that Claude Desktop sends to the organization's collector when the policy status check fails in a Code session in WSL (Windows Subsystem for Linux). For such a session, `backend_kind` is `wsl`. The collector receives it when Claude Code answers that it doesn't apply the Claude Desktop policy values and a limit from the policy is missing. The WSL check requires Claude Desktop 18.19841.0 or later.